A materials lab runs a literature-search agent in two configurations. One searches repeatedly and double-checks its findings. The other often answers without looking anything up. Both use Claude Sonnet 5, and the graduate student maintaining them wants to know what differs.

Settings affect how readily Claude Sonnet 5 calls tools. By default it is more agentic than Claude Sonnet 4.6: quicker to reach for tools and to run self-verification loops, in which it checks its own work. Two settings change this:

- **Effort**, the parameter that trades intelligence against token spend. At `high` or `xhigh`, the model shows substantially more tool usage in agentic search and coding.
- **Thinking**, which is on by default. With `thinking: {type: "disabled"}`, the model is less likely to reach for tools or consider searching.

The student compares both settings and, for more searching, keeps thinking on and effort at `high` or `xhigh`.